**Q: Linux here. I put a custom `bwrap` build first on my `PATH`, which should make the Claude Code sandbox use it. Why is it ignored?**

`PATH` order stopped deciding this. Claude Code 2.1.346 (December 11, 2026) made a breaking change on Linux: the sandbox starts your system's `bwrap` and `socat` even if other copies come first on `PATH`. To pick different programs, use the managed settings `sandbox.bwrapPath` for `bwrap` and `sandbox.socatPath` for `socat`. Both belong in managed settings, so reordering `PATH` won't have the same effect. If your setup depended on a custom copy of either program being found first, move that choice into these two settings.